An operator at an online school remembers a typo from months ago. While administering the grading agents on self-hosted Claude Managed Agents, she ran `cma-server-admin` and pasted an environment key where the command expected an ID. She hopes the coming upgrade makes the slip irrelevant.

It doesn't. Any secret that an earlier release exposed keeps working until someone replaces it, and upgrading is no substitute for that. A key passed to `cma-server-admin` in place of an ID may have been written to the server log. She should search the logs for environment keys, which have the form `sk-ant-oat01-...`, and replace every one that turns up. This cleanup doesn't depend on the new release, so she can finish it before she upgrades.